Prompt caching and prefill both changed in the Claude API release of January 15, 2025. Prompt caching, which stores prompt content for reuse, became easier to use: once a cache breakpoint was set, the API automatically read from the longest previously cached prefix. Prefill, where the developer supplies the start of Claude's response, became possible when using tools.